# Questions and answers about initializing the integration-management skill

*What is the skill, and how is it started?*
Integration-management is a post-closing M&A integration tracker in the corporate-legal plugin of Anthropic's claude-for-legal repository. Mode 1 starts it:

```
/corporate-legal:integration-management --init [--deal [code]]
```

This mode loads the deal's context, reads whatever inputs are supplied and produces a workplan in Day 1, 30, 90 and 180 phases.

*What happens if the deal has never been set up?*
The skill tells Claude to look for `~/.claude/plugins/config/claude-for-legal/corporate-legal/deals/[code]/deal-context.md`. When that file is absent, Claude is to request the deal code name, target company, close date, deal lead and outside counsel, then create the file.

*Is the purchase agreement mandatory?*
No. A term sheet or deal summary will do, as will outside counsel's to-do list or post-close checklist, an earlier workplan or tracker, a closing checklist, or just the list of Required Consents (the consents the agreement's schedule names). Even a plain description of the deal is enough. The tracker is designed for progressive build-out, so thin inputs produce a starter version that the attorney completes.

*Does legal own every task in the workplan?*
It does not. Items marked legal-supports sit with another function and are listed apart from legal-owns items. HR owns the Day 1 employee communications and benefits coverage confirmation, with legal advising on COBRA and plan terms for the latter, and the business owns customer letters. At Day 30, IT owns the data migration privacy review and facilities owns the review of real estate leases for assignment provisions. HR also owns the Day 90 harmonization documentation.